Flicker-free rendering came to Claude Code as an opt-in choice with version 2.1.89 on April 1, 2026. The mode draws on the alt-screen and uses virtualized scrollback. A user who wants this rendering turns it on through an environment variable, set as `CLAUDE_CODE_NO_FLICKER=1`.